**Summarization instructions in CLAUDE.md**

A summarization section in a project's CLAUDE.md tells the Claude Agent SDK's compactor what to preserve when it condenses older conversation history. The compactor reads CLAUDE.md like any other context and matches on intent, so the header name is not special and any clear label works.

```markdown
# Summary instructions

When summarizing this conversation, always preserve:
- The current task objective and acceptance criteria
- File paths that have been read or modified
- Test results and error messages
- Decisions made and the reasoning behind them
```